**Q: I assumed Google Cloud only served Google's own models. Can I actually get Claude running there?**

You can. Claude models can be set up and configured through Google Cloud's Agent Platform, so that assumption doesn't hold. If you want guided instruction, the Claude Academy course "Claude on Google Cloud" teaches this setup and configuration as one of its learning objectives, before going on to topics such as multi-turn conversations, tool use and RAG pipelines. To follow along you need a Google Cloud account that has Agent Platform access. The course also asks for a Claude API key, since the project in its Model Context Protocol portion calls the Claude API directly.